**Q: After I create a memory through Amazon Bedrock, what does the API hand back? I need to write a parser for it.**

The Claude API's beta Create a Memory endpoint on Amazon Bedrock returns a `BetaManagedAgentsMemory` object, which represents a text document at a path inside a memory store. An example 200 response, with placeholder values, shows these fields:

```json
{
  "id": "id",
  "content_sha256": "content_sha256",
  "content_size_bytes": 0,
  "created_at": "2019-12-27T18:11:19.117Z",
  "memory_store_id": "memory_store_id",
  "memory_version_id": "memory_version_id",
  "path": "path",
  "type": "memory",
  "updated_at": "2019-12-27T18:11:19.117Z",
  "content": "content"
}
```

The `type` in this example is `"memory"`. Have your parser accept `null` for `content`: that is its value when the response uses `view=basic`, the default for create operations. Keep the `id`, because retrieving, updating or deleting the memory requires it.